**Q: I've got branches for the Claude API stop reasons I know about. What should my Python streaming tool loop do with tool blocks under one I haven't handled?**

Raise an error that reports the early stop. A manual loop executes tools only when `response.stop_reason == "tool_use"`. After dealing with `pause_turn` and `schema_enforcement_failed`, the remaining checks look like this:

```python
tool_uses = [b for b in response.content if b.type == "tool_use"]
if response.stop_reason in ("end_turn", "refusal") or not tool_uses:
    break
if response.stop_reason == "max_tokens":
    raise RuntimeError("tool input truncated; retry with a higher max_tokens")
if response.stop_reason != "tool_use":
    raise RuntimeError(f"stopped early: {response.stop_reason}")
```

The last condition catches every leftover value and names it in the message. Only a response that stopped with `tool_use` reaches the execution code below it.